Mei tests a web shop and pastes six screenshots into Claude Code, two of them full-page captures. The API refuses the request because of image size. Her habit has been to begin a fresh conversation and add the pictures back one at a time to find the offenders.

Claude Code 2.1.333 (November 30, 2026) improved recovery from this error. When the API refuses images for their size and lists them, only those images are removed, and they stay removed on later turns. If the refusal lists Mei's two large captures, the other four remain in the conversation and she can keep working. The improvement applies when the refusal lists the images. Because the removed captures do not come back, she pastes smaller versions if Claude still needs to see those pages.